**Decision guide: rejoin failure or stale channel session in a Zoom Contact Center iOS app?**

Five symptoms are listed on the iOS Common Issues page of the contact-center skill in the Zoom plugin for Claude, a partner-built plugin kept in the anthropics/knowledge-work-plugins repository on GitHub. They are a view that never appears after the service starts, background/foreground changes breaking the session, a failed rejoin after the rejoin URL arrives, duplicate or stale channel sessions, and drift in the error callback signature. Each has a stated cause and fix. This guide separates the two that concern entering a session: rejoining and switching channels.

**Did a rejoin URL reach the app, and did the rejoin then fail?**

The plugin attributes this to one of two things:

- a URL scheme mismatch, or
- a context that has not been initialized.

Check three items before the app calls the rejoin API: the URL types config, the rejoin URL settings and the context setup.

**Are there duplicate sessions, or stale ones, after a channel switch?**

Here the plugin points to a previous service instance that was left active during the switch. Whenever the channel or campaign context changes, end the current engagement and rebuild the service item.

**Telling the two apart**

Look at what happened just before the symptom. An incoming rejoin URL directs attention to configuration and initialization, both of which are verified ahead of the rejoin call. A change of channel or campaign directs attention to cleanup, since the old service instance is still active.